Network-level failures reported by a Claude Enterprise MCP tunnel client's diagnostic command, `doctor`, fall into two groups. When DNS or TCP fails, set the stack's outbound connections beside your firewall rules and compare them. When TLS fails, ask whether a forward proxy on the path intercepts TLS. If none does, inspect the firewall. If one does, the remedy is the one for the error `certificate signed by unknown authority`. For research preview tunnels, this holds from release 3.0.0 onward.